**How to prepare a contribution to an official MCP extension**

These steps apply the terms of SEP-2133, the Model Context Protocol (MCP) extensions proposal created 2025-01-21 (Final, preserved as accepted). An official extension is an optional addition to MCP that MCP maintainers maintain.

1. **Decide whether the change needs a SEP.** A bug fix, minor update or non-breaking enhancement does not. The extension repository maintainers manage such changes, and because extensions evolve independently of the core protocol, a new version MAY ship without core maintainer review.

2. **Confirm the license.** Official extensions MUST be available under Apache 2.0.

3. **Check that you can make the required representations.** Submitting to an official extension repository states that you have the legal authority to grant the rights involved, and that the work is either your original work or something you hold sufficient rights to submit.

4. **Know what you grant.** The Linux Foundation and recipients of the specification receive a perpetual, worldwide, non-exclusive, no-charge, royalty-free, irrevocable license. It lets them reproduce, prepare derivative works of, publicly display, publicly perform, sublicense and distribute your contribution. It also lets them make, have made, use, offer to sell, sell, import and otherwise transfer implementations. No other patent, trademark, copyright or intellectual property rights pass, whether by implication, waiver or estoppel.

5. **Review names and wording.** An MCP trademark inside an extension identifier gives you no trademark rights. Third parties may not use "MCP", "Model Context Protocol" or confusingly similar marks in a manner that suggests endorsement or affiliation. For other terms that appear in an extension, MCP takes no position on their validity as trademarks.